**Q: I've been waiting for Claude to finish before touching my doc, and telling my teammate to hold off too. Does it lock while Claude is writing?**

Nothing is locked, so neither of you has to wait. In Claude Docs, you can click into the doc and type while Claude works. People with edit access can work on the same doc at the same time as you and Claude. Changes save automatically and appear in real time for everyone who has the doc open.

If you'd rather not type a change yourself, ask for it in the conversation, such as "Tighten the intro and add a risks section." Claude edits the doc and tells you what changed.